Kwame keeps the dependency spreadsheet for a small open-source project. A contributor has added the official Rust library for calling Claude, and Kwame has to fill in the license column. He also wonders whether that license covers the calls to Claude themselves.

Two separate sets of terms apply. The Anthropic SDK for Rust, the `anthropic` crate, is licensed under the Apache License, Version 2.0, and the `LICENSE` file in its repository gives the details. Use of the Claude API, the service that the SDK connects to, is governed by your agreement with Anthropic. Kwame therefore writes Apache 2.0 in the column for the library and notes that API usage falls under the agreement with Anthropic. He can add that the SDK is pre-release software in public beta and may have breaking changes.